New sandbox paths are where edited versions of mounted files go in Claude Managed Agents (beta). A mounted file is an uploaded file placed under `/mnt/session/uploads/` as a read-only copy, so the agent does not change it in place. It reads the copy, makes its changes, and saves the result somewhere else in the sandbox. Choosing a location under `/mnt/session/outputs/` also makes the edited version available through the Files API, scoped to the session.